**Claude's connectors** is the tab where an admin starts adding Claude Tag's Amplitude connector with Amplitude sign-in. The path is **Organization settings > Claude Tag > Claude's connectors**. From there, the admin clicks **Add**, selects **Amplitude**, selects **Sign in to Amplitude as Claude**, and clicks **Continue to Amplitude**. The connect form then opens. This sign-in route reaches the MCP server for Amplitude's US data center, so organizations with EU-hosted data use the API key route instead.